**Q: How do I install Anthropic's finance plugin from the command line?**

Anthropic's Finance & Accounting plugin takes two commands, run in this order:

```bash
claude plugin marketplace add anthropics/knowledge-work-plugins
claude plugin install finance@knowledge-work-plugins
```

The first line adds the plugin marketplace hosted in Anthropic's GitHub repository anthropics/knowledge-work-plugins. The second installs the plugin itself, which is named `finance`, with `knowledge-work-plugins` after the `@` sign identifying the marketplace it comes from. The plugin is primarily designed for Cowork, Anthropic's agentic desktop application, and also works in Claude Code. It supports month-end close, journal entries, reconciliations, financial statements, variance analysis and SOX (Sarbanes-Oxley) audit support.